**Paths under `/v1/messages/` in Claude Code 2.1.352**

Paths under `/v1/messages/` are used by some model requests in Claude Code 2.1.352 for Pro, Max and Ultra sessions that have custom certificate or TLS settings. The same changelog announced a wider change to come: on January 5, 2027 or later, all paid subscriptions behind a proxy or custom CA will send some requests to these paths. Anthropic's advice for both cases is that proxy rules should match this prefix:

```
/v1/messages
```